**Is this gateway address private enough for Claude Code?**

An address in `100.64.0.0/10` (CGNAT) qualifies, and so does one in the IPv6 ULA range `fc00::/7`, an RFC 1918 range, a link-local range or loopback. A hostname passes only if all of its resolved addresses are private. These are the conditions under which Claude Code's `/login` will sign in to a self-hosted Claude apps gateway. Some companies number their internal network from public IPv4 space they own; declaring those blocks is how they get `/login` to accept a gateway hosted in that space.